Moving an agent's tools onto your own infrastructure shifts security duties to you without altering compliance coverage or session history retention in Claude Managed Agents (beta). You take on isolating and hardening the sandbox, and environment variable credentials become unavailable. When the tools run in a cloud environment, Anthropic does the securing, and cloud is the recommended choice unless tools must run on infrastructure you control. The option that puts you in charge is called a self-hosted sandbox.